A sports ticketing company has stopped an old cluster that linked Claude to its seating tool. The engineer wants its tokens cancelled, then remembers that the cluster staying online was set up with the same connect token.

When you remove an install of a Claude Enterprise MCP tunnel, an Owner finds the tokens by name on the tunnel's page and revokes them: the install's own connect token and any setup token that it got.

A shared connect token is handled differently. If another install shares it, keep that token for now. After the last removal step, deleting the credentials, replace the connect token on the other install.

Here the engineer asks the Owner to revoke only the setup token, if the cluster got one. Giving each install its own connect token avoids this case, because revoking one then keeps the others connected.